**Limiting which pods can start beside self-hosted runners**

Permission to create Jobs in the namespace of Claude Code self-hosted runners is enough to launch any pod in it. When the self-hosted Agent Proxy (public beta) runs in that same cluster, an admission policy must reject pods from the runners' namespace aimed at the proxy's nodes; without one, move the proxy to a VM or a separate cluster. The namespace itself is constrained, once the runner pod template has its non-root settings, by enforcing the `restricted` Pod Security Standard:

```bash
kubectl label --overwrite namespace claude-runners pod-security.kubernetes.io/enforce=restricted
```